`filing.obj()` in `edgartools` returns a rich object for a 10-K or 10-Q, with sections and financials. A 10-K is indexed by item number, while a 10-Q uses Part/Item naming. `filing.text()` returns the whole filing as plain text for searching. Because sections are long, the `edgartools-sec-data` skill in anthropics/cwc-workshops tells the agent to extract what it needs rather than paste whole sections into a reply.

```python
from edgar import Company

filing = Company("NVDA").get_filings(form="10-K").latest()
tenk = filing.obj()

risk_factors = tenk["Item 1A"]      # Risk Factors text
mda = tenk["Item 7"]                # Management's Discussion & Analysis
business = tenk["Item 1"]

text = filing.text()
```